**Q: Can I bump a `$.state` value while my Claude Code mod is drawing its pane, say to count renders?**

No. The `ui.render` hook, which returns what Claude Code draws in a pane or another render site, is allowed to read `$.state` but not to write it. Put the write somewhere else: a callback such as a Button's `onPress` or an Input's `onSubmit`, or a hook for a different event, such as `session.start`. For example, with `count` defined by `atom` and `update` imported from `claude-code`, a button can do this:

```javascript
onPress: () => update($, count, (value) => value + 1)
```

Any `ui.render` hook that read `count` then runs again with the new value.